**A pilot customer can't link my unpublished app**

*Hi! We're still building our Claude Platform OAuth app and haven't gone live. I sent a friendly pilot customer through the linked billing approval flow, they clicked the button to go back to us, and we received `access_denied`. What did I miss?*

Most likely they aren't on your app's **Test users** list. While an app isn't live, someone missing from that list can't link it, and clicking the button that returns to your app produces `error=access_denied` on your redirect URI.

You have two ways out in the linked billing beta: add the person as a test user, or publish the app. After either one, send them to approve with a new pushed authorization request. Ignore the wording `the user declined the request`, which this cause also uses.